**Questions and answers: how memory is stored in Claude Managed Agents**

*In what form does Claude Managed Agents keep an agent's memories?*
Memories are stored as files. Anthropic's changelog on claude.com says so directly and ties a developer's control over memory to that format.

*What can a developer do with those files?*
Anthropic lists three capabilities that follow from file storage. A developer can export the memories, can manage them through the API, and can decide what an agent keeps.

*How does Claude itself get at memory during agentic work?*
Memory mounts onto a filesystem. Claude reads it and writes it with the bash and code execution tools that it already uses for agentic tasks, so the tools that handle an agent's ordinary work also handle its memory.

*When did the feature become available, and in what state?*
Anthropic announced it on April 23, 2026, in a claude.com changelog entry headed "Memory is now available on Claude Managed Agents." The entry was marked Beta and said the feature was available in public beta.

*Which kind of account does the announcement apply to?*
The changelog entry gave the account type as API and listed the feature name as Memory.